A conversation with Claude can be turned into a deck, and the person does not have to leave Claude to present it. Each slide can be edited on its own, one after another. Among the named kinds of artifacts that Claude has for common work, such as documents, presentations and designs, the one best suited to this deck-building job is Claude Slides.